SEP-2596 (created 2026-04-17) allows restoration of a Deprecated Model Context Protocol (MCP) feature. The feature MAY return to Active through a SEP that supersedes the deprecation SEP and documents the changed circumstances, and that SEP follows the same approval path as deprecation. If the feature is deprecated again later, the minimum deprecation window, the time it must stay Deprecated before becoming eligible for removal, is measured afresh from the revision in which the new deprecation takes effect.